**I call `applyHostFonts` in my MCP App but Claude's font never loads. What did I miss?**

Check your content security policy allowlist. The `@font-face` rules for Anthropic Sans point to `https://assets.claude.ai`, and `applyHostFonts` can load those files only when the UI resource's `_meta.ui.csp.resourceDomains` includes that origin:

```ts
_meta: {
  ui: {
    csp: { resourceDomains: ["https://assets.claude.ai"] },
  },
},
```

Be selective about what else goes in that array. `resourceDomains` is not limited to fonts: it also adds each listed origin to `script-src` and `style-src`, so include only origins you trust to serve executable code. For third-party fonts, bundling them into your widget is preferable to allowlisting public CDNs.